**An exact-match allowlist that omits Claude Code's default model**

An administrator can limit Claude Code to a fixed set of models through managed settings, using the `availableModels` allowlist together with `availableModelsMatch` set to `"exact"`. If the model behind the Default option is missing from that list, picking Default in `/model` is refused and the running model stays the same. Choosing one of the permitted models by name in `/model` gets around it, and the administrator can also change the allowlist. The error starts with `Can't switch to the default model`, followed by `your organization allows only the models listed in "availableModels"`.